At a planning meeting for a recipe-publishing site, a developer proposes an elaborate event-driven network of AI agents because it sounds impressive. His manager wonders whether drafting and checking recipes needs anything so complicated. Anthropic's April 10, 2026 article "Multi-agent coordination patterns: Five approaches and when to use them" addresses this habit. Anthropic says it has seen teams "choose patterns based on what sounds sophisticated rather than what fits the problem at hand." Its recommended procedure has three steps: start with the simplest pattern that could work, watch where it struggles, and evolve from there. For the recipe site, that could mean beginning with generator-verifier, in which one agent drafts and another checks, since Anthropic calls it the simplest multi-agent pattern. The team would move to a different pattern only after observing where that arrangement struggles.